**Curriculum coherence**

Curriculum coherence is one of the pedagogical commitments threaded through the Pedagogy (P) criteria of the evaluation rubrics in Anthropic's k12-teacher-skills repository. It holds that the repository's skills should help teachers work within their adopted curriculum. When a teacher uses a high-quality instructional material, abbreviated HQIM, the outputs should be coherent with that curriculum's design logic.